**I'm new to this and spend most of each reporting period chasing portfolio numbers. What can I actually get done with the Lumonic plugin for Claude?**

Lumonic's listing in the Claude marketplace names seven uses for the plugin, which connects Claude to permission-aware portfolio monitoring and reporting data. You can discover entities, fields, dimensions, and metrics, and you can build portfolio tables. On the reporting side, the plugin can summarize reporting status and identify missing submissions. It can also validate LX expressions, generate refreshable Excel formulas, and inspect source context or traceback links. All of this works within your own permissions, because Claude can only access the Lumonic workspaces and data available to the authenticated user.